**Q: When a validation agent from the plugin-dev template finds a huge number of violations, it shows just the top 10, doesn't it?**

The number for validation agents is 20. The top 10 figure belongs to the analysis agent template. In system-prompt-design.md, the system prompt reference in Anthropic's plugin-dev toolkit, the validation agent template says to group an excess of violations by type and show the top 20. Two other edge cases are covered. When there are no violations, the agent confirms that validation passed. When the rules are ambiguous, it documents the uncertainty and requests clarification.

```markdown
**Edge Cases:**
- No violations: Confirm validation passed
- Too many violations: Group by type, show top 20
- Ambiguous rules: Document uncertainty, request clarification
```